`@Claude connect` is the Slack message that produces a pairing code for Claude Tag, which is Claude working in a team's Slack channels on Team and Enterprise plans. Claude is invited to any channel first, and the command follows as a new message with no other text:

```text
/invite @Claude
@Claude connect
```

The two lines are sent separately. Claude's reply appears in the channel, is visible only to the sender, and contains the code. Only a Slack workspace admin or Grid org admin can run the command; anyone else receives a message naming who to ask.